If a Claude data export seems nearly empty because just one small file came down, the data can still be reached. A file named `manifest.json` lists the links that lead to it. The user should open that file and follow the links while signed in to the account the export came from. Only one link should be opened at a time, and each download should complete before the next link is opened.